An escape room franchise took one group of servers offline so that a new root certificate would fit, and now wants Claude reaching those booking servers again. They belong to a Claude Enterprise MCP tunnel, and a removed install comes back by adding the cluster or by adding each host. Whichever route applies, a certificate authority (CA) that was revoked must not be reused.

The franchise runs on hosts, and no first host is left for them. That takes extra work up front: get new tokens, then set up a Docker Compose host with the same tunnel and the same routes, skipping **Create a tunnel and its tokens**. After that, add each host. Timing matters too. If the tunnel's other CA still needs replacing, the install is added only after the replacement procedure's last step.